A data analyst already writes clear requests to Claude, yet her longer ones get messy. She pastes survey comments in among her directions, wants replies in a consistent shape, and is unsure how to use samples of good answers. She is looking for lessons one step past the basics.

The Intermediate level of Anthropic's Prompt Engineering Interactive Tutorial, in the anthropics/courses GitHub repository, has four chapters on these topics:

- Chapter 4: Separating Data from Instructions
- Chapter 5: Formatting Output & Speaking for Claude
- Chapter 6: Precognition (Thinking Step by Step)
- Chapter 7: Using Examples

"Precognition" is the tutorial's title for thinking step by step. Each chapter pairs a lesson with exercises. The course is intended to be taken in chapter order, so the analyst completes the three Beginner chapters before starting Chapter 4.